**Two tests before reporting success**

Before telling a user that a batch job is finished, a client of Claude Managed Agents (beta) using dynamic workflows confirms two things together. First, every workflow run has ended, and one that an interrupt merely paused has not. Second, the agent has ended its turn. Neither test suffices alone, and an idle brought on by the client itself, such as through an interrupt, is set aside. The event satisfying both is the earliest remaining `session.status_idle` with `stop_reason` `end_turn` that arrives while zero runs are open.